**I'm new to the Claude platform's Plugins API. If I only care about one particular version of a Plugin, do I have to pull the whole list and search through it?**

No, a dedicated endpoint covers this. Get Plugin Version, in the beta organization Plugins API, retrieves a single version of a Plugin:

```
GET /v1/organizations/plugins/{plugin_id}/versions/{version}
```

It handles two cases. You can fetch a specific version by its ID, or you can retrieve the Plugin's newest version. The path has two parameters: `{plugin_id}` for the Plugin and `{version}` for the version you want. The full list is available separately from List Plugin Versions at `GET /v1/organizations/plugins/{plugin_id}/versions`, and the version's `.zip` archive comes from the same single-version path with `/content` appended.